**Status watcher hangs forever on some Managed Agents sessions, yet the agent is clearly working. Cause?**

Check whether those sessions were created with a non-empty `initial_events` array. In Claude Managed Agents, that array starts the agent loop in the create call itself, so the session is created directly in `running` and never passes through `idle` on the way there. A watcher that treats the `idle -> running` transition as its signal that work began is waiting for a change that won't occur. Read `status` on the create response instead. In the Python SDK:

```python
session = client.beta.sessions.create(
    agent=AGENT_ID,
    environment_id=ENVIRONMENT_ID,
    initial_events=[
        {"type": "user.message", "content": [{"type": "text", "text": "Run the test suite."}]},
    ],
)
print(session.status)
```